**How do you request a medium amount of thinking in a computer use call?**

To get medium thinking depth from a computer use agent, two parameters work together: `thinking={"type": "adaptive"}` and `output_config={"effort": "medium"}`. They go into `client.beta.messages.create` alongside the `computer_20251124` tool, the `computer-use-2025-11-24` beta and `max_tokens=16000`. This configuration, written for Claude Sonnet 4.6, comes from Anthropic's May 13, 2026 article "Best practices for computer and browser use with Claude."

```python
response = client.beta.messages.create(
    model="claude-sonnet-4-6",
    max_tokens=16000,
    betas=["computer-use-2025-11-24"],
    thinking={"type": "adaptive"},
    output_config={"effort": "medium"},
    messages=[...],
    tools=[{"type": "computer_20251124", "name": "computer",
            "display_width_px": 1280, "display_height_px": 720}],
)
```

Here `client` is created with `anthropic.Anthropic()`.